**Reporting on several Claude for Government organizations**

To collect usage from more than one organization, there are two routes. One is to create an admin API key in every organization's admin portal, because each such key reaches only the Analytics API data of the organization it was made in. The other gives a cross-organization view through a single kind of credential, but the usage arrives in whole UTC days and is not broken out by member. That credential is the tenant usage key, and it is created by a tenant administrator.